# How to make the Claude Code VS Code extension find `claude` on Windows

Use these steps when opening Claude Code in VS Code's integrated terminal produces:

```text
Could not locate the Claude CLI on PATH. You can install it or add it to your system PATH (not only your PowerShell profile), then restart your editor.
```

The message appears on Windows, with PowerShell as the integrated terminal's shell, when the extension can't locate the installed `claude` executable on PATH. Claude Code won't launch from the extension until the lookup succeeds.

**1. Test outside the editor.** Open a fresh PowerShell window, separate from VS Code, and run:

```powershell
where.exe claude
```

**2. Interpret the result.** If no path prints, the Claude Code CLI is missing from your PATH, and you need to add its install directory. If a path prints, the entry exists somewhere the extension doesn't see: either your PowerShell profile supplies it, or PATH changed and VS Code hasn't picked up the change.

**3. Put the entry in the right place.** Define it as a user or system environment variable. The extension never runs your PowerShell profile, so an edit kept only there can't reach it.

**4. Restart VS Code.** The extension reads the PATH that VS Code captured when it started, so the new entry has no effect before a restart.